# Raising, removing, or lowering the content limit

The content limit on Claude API OpenTelemetry spans, 0.75 MB by default in Full content mode, can move in either direction. Raise it or remove it when your observability platform accepts larger payloads and you want long prompts and responses kept whole; about 4 MB is needed for a full 1M-token context window. Lower it when large requests are rejected, whether by the observability platform or by a proxy in front of it.